**We have a repository migration agent on Claude Opus 4.7 that works for about two hours and burns millions of tokens. Which effort level was designed for that?**

That workload matches `xhigh`. Anthropic added this effort level on Claude Opus 4.7 on April 16, 2026, and tuned it for long-running agentic and coding tasks, meaning those over 30 minutes with token budgets in the millions. A two-hour migration run fits both conditions. In the ordering of effort levels, `xhigh` is above `high` and below `max`, so it gives you a step between the two. No beta header was required to use it when it was released.